# Four misconceptions about invalidating the Claude prompt cache

**"Only prompt text matters."** Request settings count too. On the Claude API, the prompt cache is invalidated by a change to `effort`, the thinking configuration, the `speed` setting, the system prompt or a tool definition, among other changes. Switching the output format under structured outputs invalidates the cache for that conversation as well.

**"A small edit costs only the edited tokens."** The cache is an exact byte match on the request's prefix, ordered as tools, system prompt, messages. Whatever follows the first changed byte no longer matches and is written to the cache again. One altered word in a tool definition therefore also takes out the system prompt and the messages.

**"Right after a compaction, any change is safe."** Compaction keeps a long loop from carrying its whole history forward, and the first request after it is a good moment for cache-invalidating changes. There is an exception. Some models run a prefix check, and on those models a request that edits the system prompt or `tools` can be refused with a 400 error even at that break. Anthropic tested this on Claude Opus 5.5 and Claude Fable 5.2: requests that made such an edit and sent earlier thinking blocks back got the 400, including the first request after a compaction at a token threshold. Those changes belong in `messages`, where the platform supports it.

**"New instructions require a new system prompt."** A mid-conversation system message delivers them and keeps the cache. Per-message effort, which is in beta, does the same for an effort change. Each form is available only on certain models, so confirm support before depending on it.